# Memo to a new teammate: long conversations and fallback models

You're taking over our chat backend, so here is how server-side fallback interacts with conversation state. The feature is a Claude API beta (header `server-side-fallback-2026-07-01`): we send `fallbacks`, and a safety classifier refusal is retried on a different model.

Before changing our model, confirm that it's on the supported list: `claude-fable-5-2`, `claude-fable-5-1`, `claude-fable-5`, `claude-mythos-5-2`, `claude-mythos-5-1`, `claude-opus-5-6`, `claude-opus-5-5`, `claude-opus-5`, `claude-sonnet-5-6`, or `claude-sonnet-5-5`.

Message threads need consistency. Either every request in a thread includes `fallbacks` or none does, so never toggle it per turn. A thread doesn't store a turn written by a fallback model, and the API might skip a fallback model.

Resumable Messages change the picture in two ways. A fallback model begins the interrupted text over again. A request that resumes after `max_tokens` or the server timeout gets no fallback.

Expect less context to reach the second model than the first one had. It can't use the first model's prompt cache, because each cache is tied to one model. It answers without any preserved thinking blocks that it can't read. Once it takes over, images returned by MCP tools are left out, and no error tells you so. The tools themselves remain available: server tools, the MCP connector, and the advisor tool all carry over. Compaction and context editing do too, with the exception that a declined summary isn't retried on another model.

Our agent loop uses the tool runner. It works with `fallbacks` when not streaming, while a stream can fail after a fallback, so think carefully before enabling streaming there.